Automatic retries are on by default in the Anthropic Go SDK for the Claude API. When a request fails with certain errors, the SDK tries it again up to two times, which makes three attempts in all. Some create methods, such as `client.Beta.Agents.New()`, are retried in fewer cases than most methods, such as `client.Messages.New()`, in order to avoid duplicate resources.